On Microsoft Foundry, the type of deployment decides whether a PDF can be given to Claude by reference. PDF support is available there for all models through the Messages API, but a `file_id` source, which points to a file uploaded with the Files API, needs a Hosted on Anthropic deployment. The affected block looks like this in Python, where `file_upload` is the object returned by the upload:

```python
{
    "type": "document",
    "source": {"type": "file", "file_id": file_upload.id},
}
```